`CLAUDE_CODE_DISABLE_NONESSENTIAL_TRAFFIC` and `CLAUDE_CODE_DISABLE_FEATURE_FLAGS` are environment variables that turn off feature-flag evaluation in Claude Code. Setting either one makes Remote Control unavailable, so you can't continue the local session from claude.ai/code or the Claude mobile app. To use Remote Control, unset the variable wherever it is defined, whether that is your shell environment or the `env` block of a `settings.json` file.